**Is a deployment budget one pot shared by all scheduled runs?**

And once the money is used up, is it a hard cutoff? This is for Claude Managed Agents (beta).

**Answer:** No on both counts. A session budget is a cap on spend, calculated at public list prices. A deployment budget takes that same cap and applies it to each session that the deployment starts, so every session has its own limit.

Reaching the cap pauses the session and each of its threads. Requests that are already in progress can finish, though, and the tool calls from those requests still run. For that reason the final spend can end up above the cap.